A developer is adding live browsing support to a form that has a Social Security number field and a credit card field, and the support agents shouldn't see what customers type there. The Zoom Cobrowse SDK handles this with privacy masking, which hides sensitive fields from agents through the `piiMask` setting. The zoom-cobrowse-sdk skill in the partner-built Zoom plugin (anthropics/knowledge-work-plugins) shows three options: `maskType: "custom_input"` masks specific fields, `maskCssSelectors` takes CSS selectors, and `maskHTMLAttributes` takes HTML attributes.

```javascript
const settings = {
  piiMask: {
    maskType: "custom_input",
    maskCssSelectors: ".pii-mask, #ssn",
    maskHTMLAttributes: "data-sensitive=true"
  }
};
```

To cover both fields, the developer can give each input `class="pii-mask"`, as the skill's customer page example does, and pass `settings` to `ZoomCobrowseSDK.init`.